An internal command-line tool at an architecture firm drafts project briefs with Claude. Each run must use the particular key that the calling department hands over at launch, and that key may differ from whatever is set in the machine's environment.

This is the situation that the `api_key` argument of the Anthropic Python SDK exists for. Passing it gives the Claude API client that exact key:

```python
import anthropic

def make_client(department_key):
    return anthropic.Anthropic(api_key=department_key)
```

In its plainest form the call reads `anthropic.Anthropic(api_key="your-api-key")`. It is meant only for cases where a specific key must be injected. The firm's other scripts, which have no such requirement, should keep the preferred default, `anthropic.Anthropic()`, which resolves credentials from `ANTHROPIC_API_KEY`, `ANTHROPIC_AUTH_TOKEN` or an `ant auth login` profile. Hardcoding a real key is to be avoided.